Picture a cluster with no access to `api.anthropic.com` that has to host the tunnel stack for a Claude Enterprise MCP tunnel. A similar case is a deployment that you can't supply with a setup token. Both situations have the same answer: create the certificate authority (CA) yourself, have an Owner or Primary Owner add it in claude.ai, and give the stack its connect token. The name for this choice is your own certificates.